One codebase may call both a recent Claude model and a model released before the 4.6 generation, and it then needs two thinking configurations. For the older model, the Claude API request turns thinking on with a token budget: `thinking: {type: "enabled", budget_tokens: N}`. For Sonnet 4.6 or newer, Opus 4.6 or newer, Fable, or Mythos 5, 5.1 or 5.2, the request uses `thinking: {type: "adaptive"}` instead. The budget form cannot serve as a shared setting for every model, because Claude Sonnet 5.6, Claude Opus 5.6 and Claude Opus 5.5 answer `budget_tokens` with HTTP 400.